**Q: I live in PyCharm at work and Cursor at home, and I'm not much of a terminal person. Does my Claude Pro plan work with Claude Code in those editors, and does each one get its own quota?**

Both editors are covered, but neither gets a separate quota. A Pro, Max, or Ultra plan includes Claude Code in supported IDEs, among them VS Code, Cursor and other VS Code forks, and JetBrains IDEs such as IntelliJ and PyCharm. Sign in with the same Claude credentials that you would use in the terminal. Whatever you do in the IDE counts toward the usage limits shared across Claude and Claude Code. Installation steps for each IDE extension are under "Platforms and integrations" in the Claude Code Docs.